**Q: I work in property insurance, and sending inspectors out to check fire risk at every house is a big job. Could Claude help with that?**

Automated fire risk assessment is a practical use of Claude's vision capabilities. Instead of sending an inspector to each property, an insurer can supply high-resolution satellite imagery and ask Claude to evaluate the risk. Factors it can analyze include:

- Dense, close-packed trees near the residence
- Difficult access routes for emergency vehicles
- Branches overhanging the residence
- Overall tree density and spacing

With Claude on Amazon Bedrock, you send the satellite photo as an image part and your instructions as a text part in the same user message. Those instructions should be detailed and structured, walking Claude through specific analysis steps, because that is the key to success in complex visual analysis.